**Edited history followed by a thinking-signature 400**

Suppose an application rewrites its system prompt, adds a tool or alters an earlier message, then resends a thinking block generated before that change. On a model such as Claude Opus 5.6 or Claude Fable 5.2, the Claude API rejects the request with HTTP 400 and this text:

```
messages.N.content.M: Invalid `signature` in `thinking` block. The block is bound to a different conversation. Remove the block, or set `thinking.block_binding.prefix_mismatch_behavior` to "drop_block".
```

Any one of those three edits is enough to explain the message. The mechanism behind it is called the preserved thinking check, or the history-editing check.